**Research data and analytics for advisors in Claude**

Researching the companies and securities a client holds calls for market data, analyst estimates, company fundamentals, news, and content on funds and ETFs; FactSet supplies this multi-asset class content to Claude. Wealth firms that want to evaluate rebalancing opportunities, monitor performance or assess public and private market investment options can use proprietary data and analytics from MSCI. Each provider has a connector in Anthropic's Claude for Financial Advisors.